**Q: I'm fairly new to this. I'd like to cache my prompts, but they aren't very long. Is there a size they have to reach on Opus 4.8?**

There is. A prompt has to reach a certain length, counted in tokens, before it can be cached, and Anthropic calls this threshold the minimum cacheable prompt length. With Claude Opus 4.8, that minimum dropped to 1,024 tokens.

A prompt of 1,500 tokens clears the threshold on Opus 4.8, while a prompt of 800 tokens is still too short to be cached. Because the minimum went down, shorter prompts qualify on Opus 4.8 than qualified before. Anthropic's changelog gives the 1,024-token figure among its developer notes for Claude Opus 4.8.